**Q: Claude Code gives me `SELF_SIGNED_CERT_IN_CHAIN` on the company network. Fix?**

That error, like other TLS errors you may see with Claude Code at work, means your company injects its own certificate. Point Node at the corporate CA bundle, the file that holds your company's certificate authority certificates, by setting `NODE_EXTRA_CA_CERTS`:

```bash
export NODE_EXTRA_CA_CERTS=/path/to/company-ca.pem
```

Swap in the real path to your company's bundle. To make the setting persist, add the same line to your shell profile instead of only typing it at the prompt.